Peak season resilience is one of the eight dimensions that Anthropic's Enterprise AI Transformation Guide for Retail includes in its readiness matrix. At the "Building foundation" level (1-2), systems strain during holidays and scaling is manual. "Growing capability" (3-4) means the retailer has some cloud infrastructure and planned capacity. "Transformation ready" (5-6) describes auto-scaling and proven performance on Black Friday and Cyber Monday.